**The gap between a Slack change and Claude's new memory rules**

Right after a guest is added to a channel, or a public channel is turned private, Claude may still handle memory under the rules that held before the change. Slack first has to deliver the change to Claude, and Claude then has to finish processing it; only at that point do the restrictions begin. Anyone relying on Claude Tag memory limits should expect this interval and not treat the switch as instant.